**Q: Claude returns a tool name and arguments. How do I route those to real Python code?**

Dispatch on the name. In Anthropic's Claude customer support chatbot example, the `name` and `input` fields of the `tool_use` block (Claude's request to run a client-side tool) are passed to this method as `func_name` and `func_params`:

```python
def handle_tool_use(self, func_name, func_params):
    if func_name == "get_quote":
        premium = get_quote(**func_params)
        return f"Quote generated: ${premium:.2f} per month"

    raise Exception("An unexpected tool was used")
```

For `get_quote`, the arguments are unpacked as keywords into the application's own quoting function, which returns a monthly premium. The method formats it to two decimal places, so a premium of 100 becomes "Quote generated: $100.00 per month". That string goes back to Claude as the tool result. Any other tool name raises the "An unexpected tool was used" exception.